An internal trainer, Olu, runs a workshop where thirty engineers use Claude Code on sample repositories. He wants each session to work from the company's central instructions, without whatever notes the repository or the attendee has written.

Claude Code's built-in agents-md plugin has a mode for this: setting its `instructionFiles` option to `managed-only`. The project's checked-in and private instruction files and the person's own are dropped from the context. The organization's managed `CLAUDE.md` and the engine's memory stay.

```json
{
  "pluginConfigs": {
    "agents-md@builtin": {
      "options": { "instructionFiles": "managed-only" }
    }
  }
}
```

One gap remains. The engine attaches nested `CLAUDE.md` files on `Read`, and those attachments are not an event yet, so they still arrive. If a sample repository keeps a `CLAUDE.md` in a subdirectory, Olu should expect it to appear when a file there is read.